**Decision Guide: Removing Recordings from Zoom After Upload**

Once a cloud recording has been copied to your own storage, the Recording Download Pipeline guide in the partner-built Zoom plugin (anthropics/knowledge-work-plugins) lists deleting it from the Zoom cloud as an optional step. If you take that step, three questions come up.

**Trash or permanent delete?** The `action` parameter decides. According to the guide, `action: 'trash'` moves the recordings to trash, where they stay recoverable for 30 days, and `action: 'delete'` removes them permanently. The example picks `trash` and leaves `delete` commented out.

**Does the meeting UUID need special encoding?** The guide says to double-encode the UUID if it contains `/` or `//`, by applying `encodeURIComponent` twice before putting it in the URL. The removal itself is an HTTP DELETE to the meeting's recordings endpoint, authorized with a Bearer access token:

```javascript
async function deleteZoomRecording(meetingUuid) {
  const encodedUuid = encodeURIComponent(encodeURIComponent(meetingUuid));
  await axios.delete(
    `https://api.zoom.us/v2/meetings/${encodedUuid}/recordings`,
    {
      params: { action: 'trash' },
      // params: { action: 'delete' }, // Permanent delete
      headers: { 'Authorization': `Bearer ${accessToken}` }
    }
  );
}
```

**Delete right away or later?** For later removal, the guide provides `cleanupOldRecordings`, which works from a database of archived recordings. It selects those archived more than 7 days ago that are still marked `deleted_from_zoom: false`:

```javascript
const archivedRecordings = await db.recordings.findAll({
  where: {
    archived_at: { $lt: new Date(Date.now() - 7 * 24 * 60 * 60 * 1000) },
    deleted_from_zoom: false
  }
});
```

For each match it calls `deleteZoomRecording` and afterwards updates the record to `deleted_from_zoom: true`.